**Getting a credential for Voyage AI embeddings**

Before an application can turn text into embeddings (numerical vectors for measuring semantic similarity) with Voyage AI models such as `voyage-4`, it needs a key, and that key is issued by MongoDB Atlas. The credential is called a model API key. Create an Atlas account or log in to one, open your project, choose **AI Model APIs** from the navigation bar, press **Create model API key**, enter a name, and confirm with **Create**. Exporting the value in bash keeps it handy:

```bash
export VOYAGE_API_KEY="<your model API key>"
```

The variable name to remember is `VOYAGE_API_KEY`.